**Do input examples or programmatic tool calling force a move to `client.Beta`?**

No. Go code that calls the Claude API with the non-beta types can use both features without switching namespaces and without adding a beta header. This sets them apart from the MCP connector, which does go through `client.Beta.Messages.New` with a `Betas` value. Sample inputs and the programmatic caller list are written straight into the tool definition: the fields are `InputExamples` and `AllowedCallers`, both on `anthropic.ToolParam`. The programmatic case has one companion requirement, which is that the code execution tool `CodeExecutionTool20260120Param` appears among the same request's tools.